Support for a Claude feature is stated per offering, so a team comparing Claude Models on Google Cloud (Anthropic managed) with Claude Models on Google Cloud (Google managed) can check one feature at a time. Find the feature in the Features overview, open its page, and see whether your offering is named. The part of the page that names the supporting offerings is headed **Availability**.